`meeting.created`, `meeting.updated`, `meeting.deleted`, `meeting.started` and `meeting.ended` are the five meeting lifecycle events listed in the webhooks reference of the Zoom plugin, a partner-built Claude plugin in anthropics/knowledge-work-plugins. Each is a webhook event, a message Zoom sends when an action occurs. The first three report that a meeting was created, updated or deleted, and the last two report that it started or ended.